A touring musician keeps all his links on Linktree and wants the band's domain to open that page. He has never handled a security certificate and does not know which settings to touch.

With the Domain for Anything by WeInc plugin, the request is a sentence in chat. WeInc's own example is "point acme.com to my Linktree", and the musician would put his domain in place of acme.com. According to WeInc's listing, Claude sets this up in seconds. WeInc issues the secure https certificate, so the musician does not have to obtain one himself. WeInc also gives him the one DNS record, an entry in the domain's settings, that he must add. That last step is his: he adds the record where he bought the domain.